**Q: Zoom Meeting SDK errors 503 and 504: same problem, a missing token?**

Both involve tokens, but they describe different failures. The partner-built Zoom plugin's Windows Meeting SDK troubleshooting guide (in anthropics/knowledge-work-plugins, for SDK v6.7.2.26830) lists them separately among its OBF/anonymous join errors.

Error 504, `MEETING_FAIL_APP_CAN_NOT_ANONYMOUS_JOIN_MEETING`, is about joining. Anonymous joins are not allowed, so the app has to provide a token, and either a ZAK token or an OBF token will do.

Error 503, `MEETING_FAIL_USER_LEVEL_TOKEN_NOT_HAVE_HOST_ZAK_OBF`, is about access to raw data. An app that accesses raw data with a privilege token must also provide an OBF token authorized by the host. The privilege token alone is insufficient.